The lead of a game studio's tools team needs to tell a colleague which Claude Tag settings are really in effect in their Slack workspace, including those the workspace never set for itself. She calls Get Slack Workspace, a beta organization endpoint of the Claude API, and passes `include_inherited=true`:

```
GET /v1/organizations/claude_tag/slack_workspaces/{id}
```

With that option, `settings` holds what applies in the workspace once the organization's Slack defaults are taken into account. Without it, `settings` would hold only what the workspace stores, with null for a setting that is inherited. The option carries one failure case: the request fails with 503 rather than resolve against a settings level that could not be read. If she receives a 503, she has no resolved answer to pass along from that request.